**The field is filled in, so why not use it?**

Reading through an old integration for a restaurant-menu copywriter, a new hire notices that the reply after each early restaurant's approval contains a credential that the code throws away. They open a ticket to start sending it with that restaurant's requests. The ticket should be closed.

Those restaurants linked through Linked billing, a beta feature of Claude Platform OAuth in which customers pay for Claude usage via their own Claude organization, and approved only the deprecated scope `org:billing_attribution`. For them the code exchange does return an `access_token`, but it isn't the customer's own access token and shouldn't be used as one. The app can bill them only as its operator service account, the identity of its back end.

A real customer token comes from approving again with `billing:attribution offline_access`, once the app has both scopes on and a default workspace.